**Q: Does the growth-pulse skill put the quick wins first in its list of actions?**

No. Actions are ranked by money, not by ease. The output template for growth-pulse, a skill in Anthropic's Small Business plugin, demonstrates the intended shape with a made-up worked example for July. Its headline names the problem outright: "Lead volume is the best it's been all year, and the funnel is losing them at the quote stage." The first action is fixing quote-stage follow-up, valued at roughly USD 10,000 and described as "the largest number on the page." Answering inbound leads faster comes second, and holding paid-social spend steady comes third.